**Q: I'm new to this, and a designer friend said my Claude Opus 4.6 dashboard "looks AI-generated." I can't pin down what she means. Is there a concrete list I can put in my prompt?**

There is. Anthropic's sample `<frontend_aesthetics>` system prompt for better frontend design spells out four things for the model to avoid:

```text
Avoid generic AI-generated aesthetics:
- Overused font families (Inter, Roboto, Arial, system fonts)
- Clichéd color schemes (particularly purple gradients on white backgrounds)
- Predictable layouts and component patterns
- Cookie-cutter design that lacks context-specific character
```

Compare your dashboard with each line. A purple gradient over white is the color cliché singled out by name. The last item concerns fit: a design should have character tied to its context. The prompt follows the list by asking for unexpected choices that feel designed for that context.